If your company hasn't yet decided whether to offer zero data retention (ZDR) to its end customers on Claude Platform, work on user profiles doesn't have to wait. You can create the profiles and start sending their IDs on requests today. The order is flexible the other way too: you can get the terms before you finish adding user profile IDs to requests. Neither creating profiles nor sending their IDs depends on accepting the terms for offering ZDR.